**I heard Claude Desktop on 3P tolerates a slightly different Claude Code version from our launcher. Is that true everywhere?**

No. The tolerance, up to 30 patch releases after the version passed, is for a corporate launcher on an SSH host that has to run its own copy of Claude Code. Claude Desktop accepts only the exact version it passed in four cases:

- The launcher is on the device itself.
- The device has `sshHostProgramsPreinstalled` set to `true`.
- The device gets its configuration from the Enterprise Admin Console.
- The device runs a Claude Desktop version before 18.35363.0.

Any one of these is enough to require the match.